**Worked example: a supplier-contract agent with runs and an advisor**

A procurement team receives anywhere from one contract to several hundred at a time. It builds the reviewer on Claude Managed Agents (beta, header `managed-agents-2026-04-01`) with the Python SDK, using the `multiagent_20261001` type. Neither that type nor advisor models are available on Amazon Bedrock.

```python
agent = client.beta.agents.create(
    name="Supplier contract reviewer",
    model="claude-sonnet-5",
    system=(
        "You review supplier contracts. For more than a few contracts, start a workflow run "
        "that reads them in parallel and combines the findings. Review one or two yourself, without a run. "
        "In a run, use one agent per contract, then have a second agent review every contract. "
        "Anything that fails the review gets redone and reviewed again. "
        "One agent failing must not fail the run: list that contract as not covered. "
        "Give the run a one-hour time limit. "
        "Consult the advisor before you finish."
    ),
    multiagent={
        "type": "multiagent_20261001",
        "advisor": {"type": "enabled", "model": "claude-opus-5-6"},
    },
)
```

The prompt opens by separating work that deserves a workflow run, a background program that runs many agents, from work that the agent should do alone. Small jobs stay out of runs because each agent in a run consumes tokens.

The middle sentences cover how a run operates: how the work is divided, what happens when an agent fails, and how long the run may take. The second reviewer looks at every contract, not just those with findings.

The last sentence relies on the advisor, a model that the primary thread can consult mid-turn to plan, get unstuck, or review work before finishing. It is disabled unless configured, and its enabled form takes exactly `type` and `model`.

The block never mentions `workflows` or `subagents`, so both stay enabled by default, which permits the runs. An agent meant to work alone with an advisor would set both to `{"type": "disabled"}`.